Fewer `/code-review` comments on healthy pull requests after you edit `REVIEW.md` isn't always an improvement, since a vanished comment may have pointed to a real bug. Have Claude tell you which ones went away. A similar request handles labeling: when Claude lists the important comments made on pull requests with no known bug, you can mark the real bugs among them. Both practices concern the Noise score in Claude Code's `/eval-builder`, which is in public beta.